**How do I see the rate limits for one specific workspace through the Claude API?**

Call List Workspace Rate Limits, one of the Claude API's beta organization endpoints. It is a GET request, and the workspace you want goes in the URL as the `workspace_id` path parameter:

```
GET /v1/organizations/workspaces/{workspace_id}/rate_limits
```

Replace `{workspace_id}` with the ID of the workspace, and the response lists that workspace's rate limits. With no query parameters, you get only the groups and limiter types that have a workspace-level override. To also see the values that the workspace inherits from its organization, add `include_inherited=true` to the query string.